Server-to-Server (S2S) OAuth, User OAuth, Device Flow and the Chatbot flow are the four Zoom OAuth flows, and the Zoom plugin's OAuth flows guide in Anthropic's knowledge-work-plugins repository assigns each one a use case. S2S OAuth is for backend automation. User OAuth is for SaaS apps. Device Flow is for TV and kiosk apps. The Chatbot flow, also called Client Authorization, is for chat bots.